Site reliability engineer Hollis wraps Claude Code in a shell loop that reruns it with another model after any failure, and wants to know which failures Claude Code can absorb itself.

Fallback models cover several cases. Claude Code can move a request to another model when the primary is overloaded, unavailable, or returns another non-retryable server error; when a model isn't available to the account; when a safety classifier flags the request; or when an LLM gateway rejects it with its own 400, 401, 402, or 403 error.

These errors leave the session on the current model:

- Rate-limit and transport errors
- Authentication and request-size errors from the Anthropic API
- A denial by the organization's policy check

Hollis can name the models to try, in order, with a chain:

```bash
claude --fallback-model sonnet,haiku
```

The wrapper still has to handle the listed errors, since no switch happens for them.